New hires at a design agency keep messaging the IT lead, Hana, about a prompt in Claude Desktop asking them to approve settings from the company. Their devices got the server address from an imported file, not from machine-wide management.

`trustBootstrapDelivery`, a boolean since Claude Desktop 1.26832.0, controls that consent prompt. It covers what the bootstrap server (the company's HTTPS configuration endpoint) delivers, including sign-in addresses, inference endpoints, helper scripts and connectors. Hana turns it on in the local configuration file or an MDM profile, since a bootstrap response cannot set it:

```json
{"trustBootstrapDelivery": true}
```

Left unset, the key skips the prompt only when machine-wide device management supplied `bootstrapUrl`. On such managed devices the reverse applies: users see the prompt only if an administrator sets `trustBootstrapDelivery` to `false`.